**Taking the exercise home to real code**

Lucía maintains a payments service and learns best on her own codebase. A practice run in a simulation is useful to her, but she wants to know whether she can repeat it on code she actually ships, and what she must have in place first.

Attendees of Anthropic's "Cyber at the Frontier, Level 1" workshop get a guided walkthrough of the Claude Security plugin, done in a browser simulation. They also leave with a link to point the plugin at one repository of their own. That step carries two conditions: it needs Claude Code and it needs paid access. The workshop itself is free, so the requirement applies to running the plugin on her repository. Lucía should check that she has both Claude Code and paid access before planning to use the link.